**Q: Which SDK versions resume paused server-tool turns inside the tool runner, and do those resumes affect my iteration cap?**

The tool runner is the beta SDK helper that drives the Claude API tool loop for you. It resumes `pause_turn` on its own in Python from `anthropic` 1.1.0 and in TypeScript from `@anthropic-ai/sdk` 0.121.0. `pause_turn` is the stop reason returned when the API's server-side loop for tools like web search or code execution reaches its iteration limit. The resumes do affect your cap, because each one counts toward `max_iterations`. Releases older than those two don't resume, so `pause_turn` needs a manual loop there.